A freight-quoting terminal app in Go should display both Claude's prose and the arguments it is assembling for a rate-lookup tool, piece by piece. The developer has events arriving but needs to tell the kinds apart.

The Claude Go SDK's beta tool runner, which executes tools automatically, streams when created with `NewToolRunnerStreaming` and iterated with `runner.AllStreaming(ctx)`. Inside the inner event loop, a type switch on `event.AsAny()` identifies the event, and a second switch on `Delta.AsAny()` identifies the incremental content.

```go
switch eventVariant := event.AsAny().(type) {
case anthropic.BetaRawContentBlockDeltaEvent:
	switch deltaVariant := eventVariant.Delta.AsAny().(type) {
	case anthropic.BetaTextDelta:
		fmt.Print(deltaVariant.Text)
	case anthropic.BetaInputJSONDelta:
		fmt.Print(deltaVariant.PartialJSON)
	}
case anthropic.BetaRawMessageStopEvent:
	fmt.Println()
}
```

Text fragments come from `.Text` on `anthropic.BetaTextDelta`, and partial input JSON comes from `.PartialJSON` on `anthropic.BetaInputJSONDelta`. The newline printed on `anthropic.BetaRawMessageStopEvent` separates one message from the next.